**Q: Token usage for my fan-out shows a second batch of agents starting after the first finished. What are those?**

Those are verifiers. After the first wave of subagents completes, the Claude API orchestration-mode example (Python SDK) runs a second wave through the same subagent path, and each verifier tries to refute one result. This is adversarial verification: the checker looks for reasons a finding is wrong. Its prompt opens:

```python
"Adversarially verify the subagent result below: try to REFUTE it. Re-derive the "
"claims yourself with bash rather than trusting the result, and look for evidence "
"that contradicts them. Default to refuted if uncertain. "
```

Every verifier re-derives the claims from the underlying material instead of accepting the first answer, and an uncertain verifier defaults to refuted. It reports a summary of `refuted: <why>` or `confirmed: <why>`, citing the file and line or command output that decided it.